**Q: I'm on Claude Pro and hooked up my Hotmail account with the Microsoft 365 connector. I assumed I'd get every tool that a work account gets. Is anything missing?**

Yes, a personal account gets a smaller set. On Free, Pro, Max, and Ultra plans, Claude's Microsoft 365 connector accepts personal Microsoft accounts such as Outlook.com, Hotmail, Live, or MSN, and those accounts receive the connector's tools with these exceptions:

- all of the Teams tools
- `chat_message_search`
- `find_meeting_availability`
- `outlook_find_available_time`
- `outlook_create_filter`
- `outlook_delete_filter`
- `outlook_set_vacation`

If you ask Claude to do something with your Hotmail account that depends on one of those tools, the tool won't be there to use. The personal account option itself isn't shown on Team and Enterprise plans.